**`us-docker.pkg.dev` in the `no signatures found` checklist**

`us-docker.pkg.dev` hosts the public address to verify an MCP tunnel release against in Claude Enterprise. It is one of three checks when cosign prints `no signatures found`; the others are cosign at version 3 or later and a digest equal to the one in the published MCP tunnel releases. Verify again after checking all three. If the message remains, or cosign reports anything besides this error and `tuf refresh failed`, contact your Anthropic account team and leave the chart or image unused.